Some tasks reach their answer through a chain of steps: solving a math problem, writing code, analyzing material, or acting as an agent. Others, such as looking something up or assigning a brief label, do not. The first group is where the Claude API's thinking feature pays off most. For the second group the improvement is small, and Claude spends little reasoning on it before replying.